**Exported shell variables in Claude Desktop on macOS and Linux**

A variable set with `export` in `~/.zshrc` or `~/.bashrc` can be missing or wrong in commands Claude runs from Claude Desktop's Code tab. Try these fixes in order:

1. Start a new session and ask Claude to rerun the command.
2. Quit and reopen Desktop, then start a new session.
3. For a wrong value, check whether a saved environment or the local environment editor also sets it, change it there, and start a new session.
4. Add it to a saved local environment and start a session from that.

`PATH`, `CLAUDE_CONFIG_DIR` and `API_TIMEOUT_MS` follow their own instructions instead of step 4.